**Async tool calls: lookalike results in another tool's output**

An async tool call on the Claude Messages API is a call that the application has answered with `status: "running"` and will complete later. While it runs, Claude can use other tools, and text in their output can look like the running call's result. Claude sometimes treats that text as the real result. This caution covers async tools in general, including requests to a model such as `claude-opus-5-6`. The API can't prevent the confusion, so the application has to plan for it.